**Q: I pushed out an MCP allowlist for Claude Code, but a developer just added his own entries and got around it. How do I lock it?**

Set `allowManagedMcpServersOnly` to `true` in the managed settings file, beside your `allowedMcpServers` list. Claude Code otherwise combines allowlist entries from every settings scope. With the flag on, only the managed allowlist applies:

```json
{
  "allowManagedMcpServersOnly": true,
  "allowedMcpServers": [
    { "serverUrl": "https://api.githubcopilot.com/*" },
    { "serverUrl": "https://*.internal.example.com/*" }
  ]
}
```

The flag has to come from a managed settings source, because it does nothing in any other scope. It also locks the allowlist only: your developers can still block servers for themselves by adding `deniedMcpServers` entries to their user settings.